Computer use grants Claude access app by app, but actions taken in one app can affect other apps. Clicking a link in an email app might open it in Chrome even if Claude was never explicitly given permission to use Chrome. Claude can be prevented from seeing the Chrome window, but the link can't be stopped from opening. Computer use lets Claude operate the screen in Claude Cowork and Claude Code, and is in beta in Claude Desktop for macOS and Windows on Pro, Max, and Ultra plans.